**Knowing when old tool output was dropped**

An operations engineer monitors a document-processing agent on the Claude API. The agent's input size sometimes falls sharply between turns, and she has been guessing at the cause by comparing token counts.

The agent uses tool-result clearing, the `clear_tool_uses_20250919` context edit (enabled with the `context-management-2025-06-27` beta), which replaces old `tool_result` blocks with placeholders once context passes a trigger. Triggering happens server-side, and the API reports it. When clearing fires, the response includes `context_management.applied_edits`, with details on how many tool uses were cleared and how many tokens were freed.

She can read that field on each response and log it alongside the turn number. Her dashboard then marks every firing and shows how much context each one removed, with no need to infer it from token counts.